**Q: Did Decagon choose Claude mainly because it was the cheapest model for customer support?**

Price is not among the reasons Anthropic's case study gives. Decagon, a software platform that builds AI agents for customer support, evaluated various AI models before choosing. According to the case study, it selected Claude for two things: Claude's ability to digest and act on complex instructions, and its enterprise-grade security. The first reason connects to what Decagon's agents are asked to do, since they handle everything from simple inquiries to complex processes that previously required human agents.